An agricultural-advice service calls `claude-haiku-4-5-20251001` through Amazon Bedrock for quick questions and is weighing Microsoft Foundry for a second product. Before adding notes that survive between farmers' chats, its developer checks whether that choice would tie the team to one model or one cloud.

The memory tool, which lets Claude keep files across conversations, is an Anthropic-provided tool available on all Claude 4 and later models, including `claude-haiku-4-5-20251001`. Its status is stable on the Claude API, Amazon Bedrock (including bedrock-runtime), Claude Platform on AWS, Claude Models on Google Cloud (both Anthropic managed and Google managed), and Microsoft Foundry.

Being Anthropic-provided, it needs no input schema, and the tool itself requires no beta header. The `tools` entry is `{"type": "memory_20250818", "name": "memory"}`, and the application supplies the handler that runs the file operations.